One question to a Claude agent with thinking and tools can take several Messages API requests, so Python code repeats the same steps inside `while True`. It sends the request, appends `response.content` to `messages` with the `assistant` role, and, if Claude wants more tool calls run, adds a single `user` message whose content lists the tool results. Between storing the response and returning results sits the exit test:

```python
if response.stop_reason != "tool_use":
    break
```

The loop thus continues only while `stop_reason` equals `"tool_use"`.